Intercom tracked one speed metric and one quality metric, according to Anthropic's article "The path to an AI-native SDLC" (December 17, 2026). For speed it used averaged pull requests (PRs) merged for everyone in R&D. For quality it used downtime from breaking code changes. The article describes these as slightly different from the Claude Code team's measures and offers them as an example of picking one number for speed and one for quality.